**My problem with the Claude Code GitHub Action isn't in its FAQ. Where do I look next?**

For issues that it doesn't cover, the FAQ of anthropics/claude-code-action points to two places. First, check the repository's GitHub Issues at https://github.com/anthropics/claude-code-action/issues. Second, review the example workflows at https://github.com/anthropics/claude-code-action#examples. If what you need is to see what Claude did during a particular run, the FAQ's troubleshooting advice is to open the GitHub Action log for that run, which holds the full execution trace.